Google Cloud's Anthropic managed offering, Claude Models on Google Cloud (Anthropic managed), has compaction of long conversation history in beta for two APIs. The Messages API and Managed Agents both support Claude Fable 5.2, 5.1 and 5, Claude Mythos 5.2, 5.1 and 5, Claude Opus 5.6, 5.5, 5, 4.8, 4.7 and 4.6, Claude Sonnet 5.6, 5.5, 5 and 4.6, and Claude Haiku 5.5. Only Managed Agents includes Claude Haiku 4.5, and Claude Mythos Preview appears in neither list.